Mei, a creative technologist, keeps a reference sheet of the tools in each connector her studio uses with Claude. For the studio's animation platform she has noted the file and folder tools and now needs the exact spelling of several others.

In the Claude marketplace, the tool list of the Jitter connector, which brings Claude into files on the Jitter motion design platform, includes these five names:

```
applyConf
searchConf
searchConfBatch
getEditorApiReference
screenshotNode
```

All five are written in camel case, while tools such as `create_file` and `list_folders` use underscores, so Mei copies each name as shown. Beside them she records the abilities that the listing gives for the connector as a whole: Claude can create new files and animations, browse, inspect and edit existing ones, and capture screenshots of artboards or layers.